# Version guide: resume and GitHub setup failures in Claude Code

The same failure can look different depending on the installed Claude Code version.

| Version range | Behavior |
| :- | :- |
| Before v2.1.216 | A failed resume from the `claude --resume` picker stayed on the `Resuming conversation…` spinner indefinitely. |
| Before v2.1.223 | `claude --resume <session-id>` looked only in the current project directory and its git worktrees. |
| Before v2.1.273 | `/install-github-app` warned `Admin permissions required` when the GitHub CLI token was not authorized for an organization enforcing SAML single sign-on. |
| Before v2.1.282 | The Windows EBADF transcript read failure came with no explanation. |
| Before v2.1.285 | A resume fails if the saved transcript holds an entry the version can't read. |

**Unreadable transcript.** When Claude Code can't read or process the transcript chosen in the picker, current versions print `Couldn't resume the session.` and exit with code 1 rather than continue partially loaded. Retry with `claude --resume <session-id>`, taking the ID from the message. Below v2.1.285, a retry that fails the same way calls for `claude update` and another resume. If that fails too, `claude` starts a new session.

**ID lookup.** Current versions search the current project and then all other projects on the machine. Below v2.1.223, resume from the directory where the session last worked.

**SAML warning.** From v2.1.273 the warning reads `Single sign-on authorization needed`.

**EBADF on Windows.** Below v2.1.282, `claude --resume <session-id>` ended at `Failed to resume session <session-id>`, and a `-p` run printed only the system text, for example `Failed to resume session: EBADF: bad file descriptor, read`.